A telecom carrier is adding meaning-based lookup to the troubleshooting screen that thousands of call center agents use at once. The lead developer has a spreadsheet of candidate vendors and no idea what to put in the columns.

The vendors sell embeddings, numerical representations of text for measuring semantic similarity. Anthropic offers no embedding model, so Claude Platform developers pick an outside provider, and three factors help with the comparison:

- **Dataset size and domain specificity:** how large the model's training dataset is, and how relevant it is to the domain being embedded, here telecom support.
- **Inference performance:** embedding lookup speed and end-to-end latency.
- **Customization:** options for continued training on private data, or for specializing a model to a very specific domain.

Inference performance is particularly important for large-scale production deployments. With thousands of agents waiting on results during live calls, the carrier should examine that column closely.